Amazon Bedrock delivers streaming responses with the content-type `application/vnd.amazon.eventstream`. If a gateway or proxy on the path to Claude Code rewrites the body or the `Content-Type` header, the response can report success yet carry a different type. Claude Code refuses such a response instead of decoding a body it can't read, and no retry follows. The resulting error names both types, for example:

```text
Bedrock streaming response has content-type "text/event-stream"; expected "application/vnd.amazon.eventstream".
```